**When a new model tops the public leaderboards, doesn't that mean it's better for my research too?**

Not necessarily. Claude Academy's AI Fluency for Scientists (beta) course makes the point that new models come out often and that their public scores say little about your own work. Its answer is a personal benchmark, a repeatable way to measure whether AI is getting better at the tasks you care about. The course has you build one with five tasks, and it also has you decide in advance what you will do when AI does improve. Once you have that benchmark, you can tell in minutes whether a newly released model is better at your work.